Five retries with growing pauses, and the sailing-route planner's call to Claude Fable 5.2 still comes back with status 400 and this text:

```text
messages.5.content.0: Invalid `signature` in `thinking` block. The block is bound to a different conversation.
```

Waiting longer won't help, because retrying the same request body doesn't clear this error. It reports a failed prefix check: Claude Fable 5.2 checks each request, and the check fails when `system`, `tools`, or earlier messages were changed mid-conversation and thinking blocks were then sent back.

The rest of the error message names two exits. One is to remove the block from the request. The other is to set `thinking.block_binding.prefix_mismatch_behavior` to `"drop_block"`, a setting that requires `thinking-binding-controls-2026-08-01` in the `anthropic-beta` header. Dropping is a stopgap while the edit gets fixed: the request continues without that reasoning, and output tokens can rise.